`ICustomizedVideoContainerEvent` is the Custom UI event interface for video containers in Zoom Windows Meeting SDK v6.7.2.26830. According to the partner-built Zoom plugin's guide, it requires 6 methods. They cover a change of user on a video render element, a change of data type, a container layout notification, the destruction of an element, window messages from the SDK's child HWND, and a failed video subscription.

```cpp
class VideoContainerEventListener : public ICustomizedVideoContainerEvent {
public:
    void onRenderUserChanged(IVideoRenderElement* pElement, unsigned int userid) override;
    void onRenderDataTypeChanged(IVideoRenderElement* pElement, VideoRenderDataType dataType) override;
    void onLayoutNotification(RECT wnd_client_rect) override;
    void onVideoRenderElementDestroyed(IVideoRenderElement* pElement) override;
    void onWindowMsgNotification(UINT uMsg, WPARAM wParam, LPARAM lParam) override;
    void onSubscribeUserFail(ZoomSDKVideoSubscribeFailReason fail_reason, IVideoRenderElement* pElement) override;
};
```